**Briefing: the Motion plugin in the Claude marketplace**

Motion is a plugin listed in the Claude marketplace on claude.com. Its listing, at https://claude.com/marketplace/plugins/motion-so, carries an "Add to Claude" link and summarizes the plugin in one line: "Browse existing Motion chats, messages, job status, and saved exports."

**What the plugin does**

The fuller description names four activities. A user can browse existing Motion chats, read the messages in those chats, check the status of existing jobs, and retrieve saved video exports. The exports come with fresh download links. Each of these activities concerns material that already exists in Motion.

**What stays in the Motion app**

Making videos is outside the plugin's scope. The listing states, "Create and edit videos only in the Motion app at https://motion.so." A person who wants a new video, or a change to one, does that work in the app.

**The tools**

The plugin provides eight tools. Sorted by the form of their names, they fall into three groups:

- Four begin with `get_`: `get_chat`, `get_chat_export`, `get_motion_features` and `get_session_status`.
- Three begin with `list_`: `list_chat_exports`, `list_chat_messages` and `list_chats`.
- One has neither prefix: `job_status`.

Five of the eight names contain the word "chat", and two of those five also refer to exports. No tool name refers to creating or editing a video, which agrees with the stated rule that such work is done only at https://motion.so.